Ben administers Claude for a K-12 education organization. A friend at a startup told him that Gmail and Google Calendar were ready to link to Claude from the first day, yet Ben's teachers find nothing of the kind. Both experiences are normal. Connectors let Claude access apps and services, and many new Team and Enterprise organizations start with some already enabled, including Slack, Gmail, Google Calendar and Google Drive. HIPAA-ready and K-12 education organizations don't start with these connectors.

Organization settings > Connectors shows which connectors an organization has, and it is also where one can be removed. For Ben's teachers to use Gmail with Claude, an Owner or Primary Owner needs to enable that connector for the organization, and each teacher then authenticates individually.